Nobody at the translation agency noticed when an engineer dialed down how hard Claude works on each subtitle file. The Claude API bill fell, and weeks later editors began reporting more lines to fix by hand.

The setting he changed was effort, one of the tradeoff levers alongside budgets, model choice and multi-model architectures. These levers exchange cost for intelligence, so the saving is only half of the result. A tradeoff lever should be presented with its measured quality cost and adopted only on explicit acceptance; accuracy is never traded for cost silently.

The agency should run its evaluation at both effort levels, put the cost and quality results side by side, and let the product owner accept or reject the change. The unit to compare is cost per completed task, since a failed file bills its tokens, then the retry, then the downstream repair.